# How to rank your top Claude Code committers for a month

This recipe uses List User Activity (`GET /v1/organizations/analytics/users`), part of the Claude API's beta organization analytics. It needs a Claude Enterprise organization and an API key with the `read:analytics` scope.

1. **Set a range instead of a day.** Send `starting_date` (inclusive) so that the endpoint works in rollup mode and returns one row per user for the whole period. Leave `date` out, because the two cannot be used together. The earliest start is 2026-01-01.
2. **Close the range.** `ending_date` is exclusive, so all of March ends at April 1. It is valid only alongside `starting_date`, cannot be later than today, and can sit at most 366 days after the start.
3. **Pick the metric.** `order_by` defaults to `email_address`, but it can name a metric such as `claude_code_metrics.core_metrics.commit_count`. An unsupported value returns 400.
4. **Let the direction default.** When `order_by` names a metric, `order` defaults to `desc`, which puts the largest values first. Send `order=asc` to see the lowest instead.
5. **Cut the list with `limit`.** It accepts 1 to 1000.

```http
GET /v1/organizations/analytics/users?starting_date=2026-03-01&ending_date=2026-04-01&order_by=claude_code_metrics.core_metrics.commit_count&limit=10
```

The first page is the top ten. For a different leaderboard, swap the sort field: `claude_code_metrics.core_metrics.pull_request_count`, `chat_metrics.message_count`, `cowork_metrics.action_count`, `design_metrics.message_count`, `office_metrics.excel.message_count` and `web_search_count` are all supported. Only listed fields within each metric family can be sorted on.

If `ending_date` is omitted it defaults to today. That default is fixed when the first page is served and stays the same for later pages of the sequence.